**Prompt injection risk when an agent signs in**

Prompt injection becomes more likely to lead to bad outcomes once Claude works inside an application that needs a login. For that reason, review Anthropic's "Mitigate jailbreaks and prompt injections" guidance first, and only then decide to share an account. If the desktop task on the Claude API computer use tool does require signing in, write the username and password into your prompt and enclose them in XML tags. One example of such a tag is `<robot_credentials>`.